A lab technician named Wen wants to let a colleague message her bot and try it in a group chat. She has the colleague's handle but doesn't know whether that is the right kind of identifier.

Access control in the Telegram plugin for Claude Code uses numeric Telegram user IDs. A person gets their own ID from @userinfobot on Telegram, so Wen's colleague can look it up there and pass it along.

For the rest, the plugin's `ACCESS.md` file is the place to read. It covers DM policies, groups, mention detection, delivery config, skill commands and the `access.json` schema, and it is the reference for groups and multi-user setups. One limit applies if Wen adjusts the `ackReaction` setting: it accepts only emoji from Telegram's fixed whitelist.